**To report total Claude users I sum Chat, Cowork and the "unified" line. Also, the top skills card looks thin. Am I doing this right?**

No on the sum. When members have the unified Claude experience (Chat and Cowork brought together, reported as "Chat and Cowork unified"), count people with the overall active users figure rather than adding the products together. Including the unified category is the right move for Claude Cowork spend, tokens, or messages, but not for headcount. On the card: the Top connectors and Top skills cards in the claude.ai admin dashboard don't include "Chat and Cowork unified" usage, so activity from members on the unified experience is missing from those two cards.